# Annotated Request Log: Retiring a Vendor from a Claude Tag Bundle

An operations engineer removes a former vendor's access with a Go tool built on the Claude Tag API. The API is a beta (header value `experimental-claude-tag-2026-10-21`) open to Claude Enterprise organizations alone. Each request carries an Enterprise Admin API key together with the Claude Tag API headers, and each path is appended to `https://api.anthropic.com/v1/organizations/claude_tag/bundles/{bundle_id}`.

```text
1  GET     /domains
2  GET     /domains/{domain_id}
3  POST    /domains/{domain_id}
4  DELETE  /domains/{domain_id}
5  POST    /domains
```

**Line 1** lists the Bundle's domain entries, its allow and block rules. The list is paginated, so the tool reads all pages before deciding that two entries mention the vendor.

**Line 2** fetches the first of them by ID. The tool prints `Match.Condition`, an optional extra test on the request in Common Expression Language (CEL). Go shows `""` when none exists. The same absence is `null` in JSON, `None` in Python and Rust, `nil` in Ruby and `Optional.empty()` in Java. Rust finds the field at `request_match.condition`.

**Line 3** updates that entry, which lists other hosts that are still in use. The method is `POST` with the entry's ID in the path, and the response holds the entry. A CEL condition could not have been supplied here, because the API cannot set one.

**Line 4** deletes the second entry. The response names the removed ID in `bundle_domain_id`, which Go and C# read as `BundleDomainID`, Java as `bundleDomainId` and PHP as `bundleDomainID`.

**Line 5** adds an entry for the replacement vendor. It is also a `POST`, this time with no ID in the path, and it returns the new entry.